**Arguments and result of `installation_settings.update()` in Python**

`client.organization.plugins.installation_settings.update()` is the Anthropic Python SDK method that sets a plugin's installation setting through the Plugins API, which is available only to Claude Enterprise organizations. The target comes first and is positional; `"organization"` means the whole organization. `plugin_id` and `installation_preference` follow by keyword, and the returned setting has attributes with the same two names.

```python
import anthropic

client = anthropic.Anthropic()

setting = client.organization.plugins.installation_settings.update(
    "organization",
    plugin_id="plugin_01Hq3vX8kZcN2mB7pR4tY9wL",
    installation_preference="required",
)

print(f"plugin_id: {setting.plugin_id}")
print(f"installation_preference: {setting.installation_preference}")
```